A user asked to approve an image cannot see the inline render that the agent inspected with the Read tool; they open the file natively in Finder, Preview or a browser. Before saying yes, no or regenerate, they must be able to view it physically. For that reason the confirmation rules of the QuickDesign skill (anthropics/claude-plugins-community) forbid requesting approval of a banana edit, an image edit made with Nano Banana ahead of Seedance video generation, with words only. Claude has to supply the file path, the public URL, or both when both exist. The skill ties this to visual mismatches costing 50× downstream.